**Decision Guide: Choosing a Route Through the Conviso MCP Server**

The Conviso MCP Server connects MCP (Model Context Protocol) clients to the Conviso Platform. Which of its tools applies depends on whether a request reads data or changes it, and on how common the change is.

**1. Is the request only a lookup?** Then a read tool is the place to start. For companies, the listed tools include `get_companies` and `get_company_info`. Issues are covered by `get_issue` and `get_issues`, and vulnerabilities by `get_top_vulnerabilities`.

**2. Is it one of the most common writes?** The server has curated shortcuts for these. They cover:
- changing the status of an issue
- creating a vulnerability
- creating a project
- creating an asset
- creating a ticket
- running DAST (dynamic application security testing)
- triggering an AI-pentest

**3. Is it some other change?** The remaining write route is the generic mutation engine, a general mechanism for operations that modify data. It offers list, describe and execute operations. Because the engine is allowlisted, it is confined to permitted mutations.

Issues show how the routes divide a single subject. Looking at them belongs to `get_issue` and `get_issues`, while changing an issue's status belongs to a curated shortcut. Vulnerabilities split the same way: `get_top_vulnerabilities` sits among the listed tools, and creating a vulnerability is one of the shortcuts. The generic engine and the curated shortcuts are the two forms that the server's write tools take.